**"ZDR eligible" with an asterisk?**

*Someone summarized Claude's search results feature as working on all models and being zero-retention across the board. Is the second half as unconditional as the first?*

No. The first half holds: `search_result` blocks, which pass your retrieved content to Claude so it can cite the source and title you give, are available on every model. The second half has a condition. The feature is eligible for zero data retention (ZDR), but restrictions apply to Covered Models. A model supporting search results therefore doesn't settle its ZDR treatment, and you should check whether the model you call is a Covered Model. The eligibility applies to the `/v1/messages` endpoint with a `search_results` source.